**Bringing vulnerability findings into existing workflows**

A team that wants its own systems to read findings, resolve or reopen them, list projects, or create and manage projects and the repositories inside them can do so programmatically, and it can have those systems alerted by webhook whenever a new finding arrives. The programmatic access comes from the Claude Security API, which Anthropic introduced on October 21, 2026.